An administrator at a property management company is happy for staff to let an AI agent look things up in connected business tools. She does not want it changing records in those tools, at least not yet.

Per tool connector controls address this. Anthropic announced them on April 9, 2026 for Claude Cowork deployments. They let admins restrict which actions are available within each MCP connector, the integrations that link Claude to outside tools. One example Anthropic gives matches her case: allowing read access but disabling write operations. She sets this in the admin console for each connector she wants to limit. The permissions apply org-wide, so the restriction she chooses covers everyone in the company who uses that connector.